Claude-powered artifacts come with three listed abilities in Anthropic's July 25, 2025 article. Users can use a Claude API within their artifacts. They can process files and create rich UIs (user interfaces) with React. They can also see, fork, and customize any artifact. These abilities apply to the interactive AI-powered apps that people build and host in the Claude app.